**Questions and answers about the Enginy plugin for Claude**

Enginy is a B2B prospecting plugin in the Claude marketplace. The answers below reflect what Enginy's listing says about it.

*What does the plugin connect to?*
It includes a connector named Enginy, which connects to openapi.enginy.ai.

*Can credit use be seen in advance?*
Yes. The listing says credit estimates are shown before an import. The build-targeted-lead-list skill applies this by previewing AI Finder matches and estimated credits before a list is imported. Alternatively, it can search existing records.

*By what criteria can prospects be found?*
The build-targeted-lead-list skill finds them by role, industry, location or buying signal.

*When are the emails written?*
At send time. The ai-message-builder skill uses AI Messages to generate full emails then, personalizing each one with the prospect's company and role. It also previews an example with missing data.

*What does the listing say about unsubscribing?*
It says to include an unsubscribe option in every cold email and to honor opt-outs. The description of ai-message-builder also lists including an unsubscribe option.

*What happens after a campaign launches?*
The plugin tracks replies after launch. For a closer look, the campaign-performance-analyzer skill locates where a campaign loses prospects. It uses Enginy campaign data to compare engagement and replies from step to step, to identify the weakest point and to choose what to test next.